`ant beta:environments list` supplies the environment IDs for a key audit after you restore a self-hosted Claude Managed Agents database. The audit is needed because environment keys, which workers authenticate with, return to their backed-up state. From the old archive's top directory, pass each ID to `list-keys` as `-env`, together with `-all`:

```bash
echo "$ANTHROPIC_API_KEY" | ./cma-server-admin list-keys \
  -base-url http://127.0.0.1:8400 -env env_01595EKxaaTTGwwY3kyXdtbs \
  -key-file - -all
```

Any key that you had revoked must be revoked again: give its `etok_...` ID to `./cma-server-admin revoke-key` as `-key-id`.